**Q: I've got the custom connector form open in my Claude Tag bundle for the Atlassian gateway. It's an API token with scopes, so I pick Bearer, right? And what goes in the other fields?**

Choose **Basic**, not **Bearer**. After entering a **Name**, fill in the form this way:

- **Username**: the email of the dedicated Atlassian account for Claude
- **Password**: the API token
- **Allowed websites**: `api.atlassian.com`

Under **Path prefixes**, add both of these:

```text
/ex/jira/<cloud-id>/
/ex/confluence/<cloud-id>/
```

Replace `<cloud-id>` with your Atlassian site's cloud ID, using the same ID in both prefixes, in lowercase. You can find it at `https://<your-site>.atlassian.net/_edge/tenant_info`. Click **Connect** to save the connector.